`ANTHROPIC_CUSTOM_HEADERS`, delivered through Claude Code server-managed settings (Claude for Teams and Claude for Enterprise), needs approval or not depending on the headers it contains. Headers that only tag requests, such as `Accept-Language`, apply without the security approval dialog. A line requires approval when it names a credential, an org or tenant selector, a routing or host override, or an API-behavior header. `Authorization`, `X-Api-Key`, `Host`, `anthropic-beta` and the `X-Amzn-Bedrock-*` headers are examples. Before v2.1.251, every value of this variable applied without approval.